During protocol planning, Intelligent Trials customers can predict which clinical trial sites align with enrollment goals, according to the listing for the Medidata plugin in the Claude marketplace. The listing attributes this ability to Predictive Site Ranking, which Medidata's MCP provides together with Platform Help, its tools for querying Medidata's platform documentation.